**Q: Who sits on a Safety Monitoring Committee, and what's its job? I'm working from the protocol template in Anthropic's healthcare repository.**

The clinical trial protocol template in anthropics/healthcare defines a Safety Monitoring Committee (SMC) as a small group of experts who review data from a particular study, with at least two members who are independent of the protocol. Generally, independent investigators and biostatisticians should be included. The committee's primary responsibility is to monitor participant safety. In doing so, it considers study-specific data as well as relevant background information about the disease, the intervention and the target population under study.